A longtime Model Context Protocol (MCP) contributor, Ingrid, wants to change how the project is governed. She has watched protocol proposals pass with a majority of Core Maintainers and expects that to be enough for hers.

It is not. In the Specification Enhancement Proposal (SEP) process, acceptance requires more than half of the Core Maintainers to vote in favor, but a proposal that amends governance also has to satisfy the stricter requirements of the governance amendment procedure. Amendments to the governance document itself follow that procedure instead of the SEP process. Ingrid should also know that SEP voting does not displace the Lead Maintainers, who keep their existing authority. Before drafting, she should read the amendment procedure and plan for its requirements.